**If the key that signs our agents' grants gets exposed and we have all the tokens revoked, are we safe at that point?**

Not yet. In self-hosted Claude Managed Agents, revoked tokens can keep working until they expire, and revocation is the second step rather than the first. Whoever holds the signing key for workload authorization grants (beta) can sign as any agent, and a leaked key works until every authorization server drops it.

Begin right away by following every leak rule from the issuer setup. Where those rules speak of receivers, authorization servers are included. After that, have each authorization server revoke your agents' tokens, and plan for the period until those tokens expire.